# Questions about what `/ip-legal:clearance` lets Claude report

These answers describe the instructions in `/ip-legal:clearance`, the first-pass trademark triage skill in Anthropic's claude-for-legal repository.

**Can Claude quote a registration number from memory?**
No. Any USPTO registration number in the output must have come from the search that was run, and inventing a registration is forbidden. The skill's rule is "Do not supplement silently."

**How is a mark that the user brought up treated?**
Claude may describe it, but has to say that the user mentioned it.

**What if the record has no first-use date?**
Guessing is not allowed. The entry reads "first-use date not available from search result".

**Does the adjacent families sweep disappear when no search tool is connected?**
It does not. Adjacent families are groups of substitute words that a competitor might choose when the direct mark is unavailable. Lacking a connector, Claude states that fact and lists the families as explicit next-step input for a full professional search. When a trademark search tool is connected, Claude instead searches each family that the user confirmed (exact, phonetic and, where relevant, translation of foreign equivalent) and enters the results in the Similar Marks table with the `Adjacent family` source noted.

**Will the output ever say that two marks are "not confusingly similar"?**
The skill tells Claude never to reach that conclusion. For uncertain cases it supplies two wordings: "Similar marks found — confusion assessment required before adoption" and "Factors cut both ways; attorney judgment required."

**When may Claude write "no similar marks found in the databases searched"?**
Only after a real search was run. Otherwise the output carries the skill's fallback statement, which begins "No database search was run."